The individual extra usage limit is a cap that applies to you personally in a one-to-one Slack DM with Claude Tag, the Claude app in Slack. Usage in such a DM is billed to your own seat. When your own extra usage limit is the cap that usage hit, Claude posts a message beginning "You've reached your individual extra usage limit, so I couldn't finish this turn."